**Q: My search printed 0.71 for one chunk and 0.72 for another. Higher score wins, so 0.72 is the better match?**

It's the reverse. In the RAG (retrieval-augmented generation) example from Claude Academy's "Claude with Google Cloud's Vertex AI" course, the custom Python `VectorIndex` class returns cosine distance scores, and a lower distance means the content is more similar to the query.

For the question "What did the software engineering dept do last year?", the search returns two chunks. "Section 2: Software Engineering - Project Phoenix Stability Enhancements" has a distance of 0.71, and the Methodology chunk has a distance of 0.72. The Software Engineering chunk is therefore the closer match, although both results are relevant to the question.